**Keeping large tool output out of the parent loop**

An orchestrating agent on the Claude API can get the answer from a huge tool result without ever holding that result. The approach is to start a second messages loop inside the first, give it a separate context, and let it call the tools and read their output. When it finishes, it passes back one line, and the bulky payload stays behind in the inner loop's history. This nested loop is what the Claude Cookbook's cost optimization guide calls a subagent.